Raoul Plickat, CEO and co-founder of Pressmaster, explained in Anthropic's case study why his company relies on Claude. "We primarily use Claude for content creation because it consistently produces outputs that feel closer to human reasoning and expression," he said. In his view the depth, structure and nuance suit thought leadership and long-form material particularly well. Pressmaster described using Claude Sonnet 4.6 for most content generation and Claude Opus 4.6 for heavier reasoning.